Where a cloud account link for Claude Platform user profiles begins depends on one question: is this an AWS account that should get zero data retention (ZDR) or Enterprise Frontier Safeguards? If so, the link is always initiated from AWS, after asking the Anthropic account team for the procedure. For other AWS accounts and for Google Cloud projects, the work falls to an admin or owner of the organization that creates the user profiles for end customers. That person begins in Anthropic's Verification Portal (`portal.anthropic.com`), under **Linked accounts**.